Peak-hour "server overloaded" errors are what prioritized handling on the Claude API helps minimize, and a team building an agent may hope to use it. Whether it can depends on the API. Messages API requests on supported models can be prioritized under an existing Priority Tier commitment, a type of contract that is no longer sold. The legacy service tiers feature behind that handling is not available in Managed Agents, so an agent built there cannot use Priority Tier.